A small research firm runs an agent that works through market reports for hours. The person who watches its spending asks the team a question: if the agent is handed another tool late in the job, are the savings from earlier caching lost?

According to Anthropic, they are kept when the tool arrives through a `tool_addition` block. On the Claude API, this block goes in a mid-conversation system message, which is a system message inserted after the conversation has begun, and it can carry the tool's full definition. Anthropic's stated result is that "a long-running agent keeps the savings from everything already cached", since the change does not invalidate the prompt cache. The capability was announced in beta on September 22, 2026, and the team uses it by sending the `inline-tools-2026-09-15` header.